**I'm new to this. How much RAM should I give one Claude Code session on our self-hosted runner, and can the request be lower than the limit?**

Begin with 4 GiB for the request and 4 GiB for the limit. That satisfies the 4 GB minimum in Claude Code's system requirements, and it is a starting point you can raise, not a fixed requirement. Don't set the request lower: matching the two lets the scheduler account for the container's full memory.

Be careful with the ceiling. Once the container hits its memory limit, the kernel kills processes inside it, and a session can end in the middle of a task. Self-hosted environments, which run cloud sessions on runners in your own network, are in public beta on Team and Enterprise plans.